To follow the main tutorial on using Claude for classification in Anthropic's claude-cookbooks repository, a reader opens the notebook `guide.ipynb`. Files used for examples and testing are stored in `data/`, while the scripts for evaluation are kept in `evaluation/`. All three sit inside `capabilities/classification/`, the folder of the guide named "Classification with Claude."